Nine groups make up the overview that a user sees before choosing what to change in a regulatory-legal profile. They run from Company / who you are, Regulators we watch and Policy library, through Materiality threshold, Gap response process and Feed configuration, to People, Workflow and Integrations. Current values appear as one-line summaries. Claude is told to present this grouped map by the customize skill of the regulatory-legal plugin, part of Anthropic's claude-for-legal repository on GitHub.